Lena, an iOS developer, keeps the tools on her Mac under Homebrew and is trimming the list. She wants Claude Code removed, but she remembers seeing two similar package names and isn't sure which command applies.

Homebrew distributes Claude Code as two casks, a stable one and a latest one, and the uninstall command has to name the cask that was installed. If Lena installed the stable cask, she runs:

```bash
brew uninstall --cask claude-code
```

If she chose the latest cask, the name carries a suffix:

```bash
brew uninstall --cask claude-code@latest
```

These commands are for Homebrew installations of Claude Code; other install methods have their own steps. Should `claude` still run once the cask is gone, she probably has a second installation or a shell alias left by an older installer.